Ten minutes before the morning meeting, Kwame, a mobile developer, cannot remember everything he touched yesterday. The `/standup` command in Anthropic's knowledge-work engineering plugin (from `anthropics/knowledge-work-plugins`) generates a standup update from recent activity such as commits, PRs, tickets and chat. He types it with nothing after it:

```
/standup
```

What happens next depends on his setup. If his tools are connected, Claude pulls his recent commits, PR activity and ticket updates and builds the update from them. If they are not, Kwame tells Claude what he worked on, and Claude formats it. Either way he walks into the meeting with a written update, and the command does not require any connection to produce one.